On second shift, an inspector finds burrs on a batch of machined brackets and starts the write-up. He has a vague feeling that he has seen this before, but the line is waiting and he plans to ask about it later.

The `ncr-writeup` skill in Anthropic's Claude for Manufacturing plugin does not leave that question for later. It tells Claude to run the recurrence search, a look for earlier occurrences of the problem, automatically when the nonconformance report (NCR) is written, and not when somebody thinks to ask for it. The skill's reasoning concerns attention: the moment of detection is the only moment anyone is looking at this part and this defect. If the question is not answered then, the skill says, "it is not answered at all." The inspector therefore does not need to request the search separately.